**Setup pages that never appear on Windows**

A Windows user enables Chrome integration in Claude Code and expects a browser tab asking them to connect the Claude in Chrome extension, but no tab appears. Updating Claude Code is the recommended fix for setup pages that fail to open. The failure could occur on Windows in releases earlier than v2.1.211, and `claude --version` shows which release is installed.